**This is my first time opening a pull request against anthropics/claude-cookbooks and I'm staring at an empty description box. What are the maintainers expecting me to put in there?**

Four things, according to the Claude Cookbooks contributing guide (CONTRIBUTING.md). Say what changes you made, explain why you made them, describe how to test them, and list the numbers of any related issues. If your pull request fixes a notebook so that it reads its API key from an environment variable, for example, the description would name that change, give the reason for it, tell the reviewer how to check that it works, and include the number of the GitHub issue it relates to, if there is one.